When the slicing program at a 3D-printing service freezes, the desktop wrapper throws a long exception full of directory names from the operator's machine. The developer lets it propagate and assumes the SDK tidies it up.

The computer toolset, in beta in the Claude Python and TypeScript SDKs, does not hide local paths, either in a tool's error text or in the text a tool returns. Both are passed on for Claude to read, cut at 4,096 characters. The fix is to catch exceptions inside each tool and raise `ToolError` (throw it in TypeScript) with chosen wording. In a Python subclass of `BetaAbstractComputerToolset20260801`, where `self.display` is the developer's desktop wrapper:

```python
def left_click(self, context, input):
    try:
        self.display.click(input.coordinate, input.text)
    except Exception:
        raise ToolError("The click failed. The slicer is not responding.")
```

Text returned on success needs the same check for paths.